`agents.archive` is the IAM permission for retiring an agent on Claude Models on Google Cloud (Anthropic managed), through `POST /v1/agents/{agent_id}/archive`. No delete permission accompanies it, because an agent can be archived but cannot be deleted. Three other resources differ: sessions have `sessions.archive` and `sessions.delete`, environments have `environments.archive` and `environments.delete`, and vaults have `vaults.archive` and `vaults.delete`.